A percentage of core lines of code is meaningless unless the report says what "core" included, so Claude records that definition beside the absolute and percentage figures for code that the gates would make unreachable, both arrived at by reading. Three more items accompany them: how many entry points out of the total would close, how each candidate moves along the reachability axes (pre-authentication to post-authentication, for instance), and which functionality the regression suite covers, with a statement that it has not been run. These are the measurements of Default Attack Surface Reduction, Stage 1 of the Claude Security plugin's attack-surface-analysis skill.